The DualEntry plugin for Claude, which works with a user's DualEntry accounting data, can draft revenue recognition contracts. Its Claude marketplace listing says these contracts come with automated billing and recognition schedules. Three of the plugin's listed tools concern contracts: `create_contract`, `get_contract_detail` and `preview_contract_schedule`.